A Claude for Government tenant administrator who wants the last 30 days of usage and estimated spend across the tenant's organizations doesn't need to pick dates first, because 30 days is the range that loads on opening the beta **Analytics** page in the tenant admin portal. An administrator who looks for that page in the portal and finds no **Analytics** tab has one step to take, which is to get in touch with their Anthropic representative.